Elias wants to phase out an argument on a public helper in the Anthropic Python SDK, but people are still passing it and the next major release hasn't come. Deleting it today would break their code.

For retiring a parameter before a major version, CLAUDE.md in anthropics/anthropic-sdk-python lays out four steps:

1. Keep the parameter in the signature, and keep it working.
2. Emit a `DeprecationWarning` when it's passed, with a `stacklevel` that points at the caller's line.
3. Add a `@deprecated` overload, so that type checkers flag the call too.
4. Remove it at the next major, and record the removal in `MIGRATION.md`.

Elias does the first three now. Users then get a warning at runtime and a flag from their type checker while their calls continue to work. The deletion waits for a major version, which the guide calls rare and a maintainer's call.